**The `mode` field of the Claude Code managed settings configuration**

`mode` describes how an organization serves Claude Code managed settings to its members. It appears in the response of the Claude API endpoint `GET /v1/organizations/claude_code/managed_settings/configuration`, which is in beta and available to Claude Enterprise organizations only. The field is an object, not a plain string, and its `type` is either `organization` or `rbac_groups`. A response in organization mode contains:

```json
"mode": {
  "type": "organization"
}
```